**Sending a version or a workspace ID with a file metadata request**

When a request for a file's metadata in the Claude API carries an API version string or a workspace ID as a header, two optional headers hold those values. The version goes in `anthropic-version`, for example `2026-10-21`, and the workspace ID goes in `anthropic-workspace-id`. Get File Metadata (`GET /v1/files/{file_id}`) accepts each of them as a string.